# Code review: paging through a service account's workspaces

The submitted Python function uses the `requests` library to call the Claude API's List Workspaces For Service Account endpoint. Its `token` argument is an OAuth access token with the `org:admin` scope.

```python
def list_workspaces(sa_id, token, limit=1):
    url = f"https://api.anthropic.com/v1/organizations/service_accounts/{sa_id}/workspaces"
    headers = {"Authorization": f"Bearer {token}"}
    params, out = {"limit": limit}, []
    while True:
        body = requests.get(url, headers=headers, params=params).json()
        assert len(body["data"]) <= limit
        out += body["data"]
        if len(body["data"]) < limit:
            return out
        params["page"] = body["next_page"]
```

**The assertion can fail on valid output.** When the service account has no explicit default-workspace membership, the implicit one (`implicit: true`) leads the first page. At `limit=1`, that page may carry up to 2 entries, the implicit one plus one explicit membership, so that a cursor can be derived. Remove the assertion.

**The stop condition is wrong.** The response consists of `data`, an array of `ServiceAccountWorkspaceMember` objects, and `next_page`. A null `next_page` is the signal that nothing is left, so test that field instead of counting entries.

**The page size is small.** The `limit` parameter accepts 1 to 100 and defaults to 20. A larger value means fewer requests.

**Stale cursors are not handled.** A `page` value that no longer matches an active membership produces a 400 invalid-request error. This happens after the membership is removed, the workspace is deleted or the service account is archived, and the remedy is a restart from page one.

The revised loop body is:

```python
resp = requests.get(url, headers=headers, params=params)
if resp.status_code == 400 and "page" in params:
    del params["page"]
    out = []
    continue
resp.raise_for_status()
body = resp.json()
out += body["data"]
if body["next_page"] is None:
    return out
params["page"] = body["next_page"]
```